**Q: I have neither Rosetta nor FoldX on my machine. Am I right that the interface numbers in my binder-gauntlet dossier then count as uncalibrated?**

You are. The dossier template in Anthropic's binder-gauntlet skill heads section 7 "Interface metrics (uncalibrated unless Rosetta/FoldX available)", so without either tool the values carry that caveat. The section lists five quantities: buried SASA (solvent-accessible surface area), shape complementarity, H-bonds/salt bridges, buried unsatisfied polar atoms, and the interface hydrophobic fraction. The template asks for the binder designs and the positive control to be shown side by side, which follows its general rule that control numbers sit next to design numbers.